Yusuf, a site reliability engineer at a bank, has a hash of a stored note and wants to guard his next update with it, but he is unsure how deep to nest it in his Terraform code.

In the Anthropic Terraform provider's `anthropic_beta_memory` resource, which manages a text document in a memory store, `precondition` is the condition an update must satisfy. It requires a nested attribute named `content_sha256`, and inside that sits an optional string, also called `content_sha256`:

```terraform
precondition = {
  content_sha256 = {
    content_sha256 = "<expected hash>"
  }
}
```

The inner string is the expected hash of the stored memory, 64 lowercase hexadecimal characters. Typically it is the `content_sha256` returned by a prior read or list call. Yusuf can also compute it locally as the SHA-256 of the UTF-8 content bytes, since the server does not normalize content.